A tech lead at an online retailer drafts an approval rule that asks for one reviewer by default and adds a second when the change is rated risky. A colleague asks what happens if the rating never arrives.

In Claude Approvals, in public beta for Team and Enterprise organizations, the rating comes from a classifier, which answers a question about the pull request. A rule depends on the answer when the classifier's name is written in a condition: either the rule's own `if` or the `if` of an `override`.

The draft is the wrong way round. The rule's own verdict applies when a run gives no answer, so the strict verdict belongs on the rule itself. The lead sets two people there and puts the lighter verdict in an override with `if: "repo/change_risk = low"`. He makes this move once the classifier answers well under `advisory`, where it decides nothing.